**Can I preview tool results with `generate_tool_call_response()`?**

*The name sounds like it just formats a message. I want to call it early on my Python tool runner to peek at what would be sent back to Claude.*

It's no preview. `runner.generate_tool_call_response()` executes the tools, so a tool that writes a file really writes it. On the Claude API's beta tool runner (`client.beta.messages.tool_runner`), call it only after reading the turn's message with `stream.get_final_message()` and confirming that `stop_reason` is `tool_use` or `pause_turn`.

For every other stop reason, never call it for that turn. `max_tokens` shows the risk: with eager input streaming, truncated tool input parses into a partial object, which is unsafe to act on. A paused turn has no tool results, so expect `None` there.